**Natural-language security queries and automated classification for Claude data**

Keeping track of sensitive data that gets shared with AI tools is the goal of one Claude governance integration that classifies data automatically and supports security queries written in natural language. That integration comes from Eon, and it runs on the Claude Compliance API, Anthropic's interface that security platforms use to monitor Claude activity. In a Claude Enterprise organization, only the Primary Owner can enable that API; an access key is then created and the organization is connected to the security platform.